**Q: Our old batch pipeline predates Linked billing and has no `billing_policy` anywhere. Must we add `bill_to: self` to each request now?**

No change is required. In Linked billing, the Claude API beta that lets linked customers pay for their usage, setting `bill_to` to `self` marks a request as paid by your own organization. Inside a message batch, omitting `billing_policy` altogether gives the same outcome: the request is billed to you as usual.

Omitting it also saves a header, since only requests that send `billing_policy` need `user-profiles-billing-2026-10-01`. What you can't do is mark a batch request for the customer, because Message Batches can't bill a customer. Organizations that Anthropic has limited to billing customers can't use Message Batches at all.